Sensitivity labels in a Claude Enterprise organization are set up in two parts: connecting a Microsoft Entra tenant and choosing which labels to block. Both parts are Owner-only, meaning they remain with Owners and Primary Owners. The Privacy admin permission on a custom role, which handles settings such as data retention and sharing, doesn't extend to sensitivity label setup.